Something specific noticed on a Shopify storefront, such as an observation about a product page, a collection, an offer, signup or cart recovery, can become a conversion rate optimization experiment whose outcome is measurable. In the Claude marketplace plugin Shopify Sales & CRO Skills - Automations.app, that step starts from a storefront URL that the user supplies, and the skill responsible for it is shopify-cro-experiments.